`client.beta.organization.retrieve()` in the Anthropic Python SDK (`anthropic>=1.1.0`) calls the Admin API endpoint `GET /v1/organizations/me` and returns the organization's `name` and `id`.

```python
client = anthropic.Anthropic(profile="admin")
org = client.beta.organization.retrieve()
print(f"Connected to {org.name} ({org.id})")
```

Look at the printed name before making any other Admin API call. An admin credential is bound to one Claude Console organization, and each call that follows reads or writes that organization.